**The built-in browser in Claude Desktop**

The built-in browser is a web browser included in the Claude Desktop app. On desktop, it is the default that Claude uses for browser use in Claude Cowork, meaning tasks where Claude drives a browser. The alternative is the user's own Chrome browser, which Claude operates through Claude in Chrome when Chrome is the user's preferred browser. Either way, the desktop app must be open while Claude drives the browser.